A frontend developer is sketching a table for an internal dashboard of agent activity, and she needs to know which columns she can fill from a single call.

The List Sessions endpoint for Managed Agents on Amazon Bedrock (beta, `GET /anthropic/v1/sessions`) supplies them. Every session in the response's `data` array has twelve fields: `id`, `agent`, `archived_at`, `created_at`, `created_by_me`, `resource_arn`, `resources`, `status`, `title`, `type`, `updated_at` and `usage`.

`type` is always `"session"`, so it needs no column. `title` is a human-readable name that is null until set, and `created_by_me` is true when the caller making the list request created that session. `status` is one of `"rescheduling"`, `"running"`, `"idle"` or `"terminated"`. The list forms of `agent` and `resources` are brief, so a detail view should retrieve the individual session to read them in full.